**Setting a model alias that older `/model` versions refuse**

On Claude Code versions earlier than v2.1.265, one alias spelling has to be set through settings or the `--model` flag, because typing it into the `/model` command produced the `Model '...' not found` error. Updating Claude Code is the other way out of the problem. The spelling affected is `opusplan[1m]`.